Brevity matters when the same text accompanies each message that every member of an organization sends to Claude. A few direct, specific sentences keep conversations more efficient than several paragraphs of explanation. That's the situation with organization instructions on Team and Enterprise plans: the field accepts up to 3,000 characters, but the owners who write in it are advised to stay concise.